A community radio station runs a playlist server and a studio-booking server, each speaking MCP (Model Context Protocol) on the internal network. The developer has started writing a small dispatcher to decide which server should get each of Claude's requests.

That dispatcher is unnecessary with MCP tunnels on Claude Platform, a research preview that requires requesting access. The proxy, Anthropic's routing component that runs in the station's network, already does the job. Every upstream MCP server, meaning a private server the proxy routes to, is exposed as one subdomain under the tunnel domain. The proxy reads the hostname of each request and forwards it to the matching upstream, so playlists get one subdomain and bookings another.

The proxy also validates that upstream IPs fall within an allowed range, so both servers' addresses need to be inside that range.